Before submitting their Zoom app, two founders of a coaching platform argue over permissions. One wants to tick every box now in case they add call recording or phone features next year. The Zoom plugin's authentication guide, in Anthropic's knowledge-work-plugins repository, advises against that: request only the OAuth scopes (the named permissions such as `meeting:read`) that the app needs. It gives two reasons. More scopes mean more friction for users, and fewer scopes give a better chance of approval. For future features, the guide says to add scopes incrementally as features grow. If the platform today only creates and reads sessions, it can ask for `meeting:write` and `meeting:read`, and add `recording:read` once a recordings feature is actually built.